A price comparison site sends shoppers elsewhere to buy, so it has no cart at all. Its developer, Hana, wants the assistant never to offer adding an item to one.

In `anthropics/commerce-agents`, a system the business does not have is called absent, and the commerce-builder command `/scaffold-commerce-agent` turns its config switch off. `ShoppingAgentConfig` has `enable_cart`, `enable_orders`, `enable_policies` and `enable_fulfillment`. `MerchantAgentConfig` has `enable_listing_edits`, `enable_inventory`, `enable_pricing` and `enable_campaigns`.

Turning a switch off removes that system's tools and prompt lines on every path, and its flow is not indexed. The backend method still exists but raises `NotImplementedError`, so nothing calls it by accident. Hana switches off `enable_cart` and writes the cart methods that way. On the merchant side, a venue with no restocks is another example of an absent system.